`audience` and `jwks` are two Workload Identity Federation settings on the Claude API that are best left alone by default. Give a rule an `audience` only if your workloads mint tokens with a custom audience. Avoid inline keys in an issuer's `jwks` attribute, as they rotate only when the configuration changes; OIDC discovery should supply the signing keys. This issuer, written for the Anthropic Terraform provider, relies on discovery:

```hcl
resource "anthropic_federation_issuer" "github" {
  name       = "github-actions"
  issuer_url = "https://token.actions.githubusercontent.com"
}
```